**Which model ID a gateway sees for a mapped alias**

After a routing alias is mapped to a Claude model in Claude Desktop on third-party (3P), the provider keeps receiving the alias itself, which is the `name` value of the `inferenceModels` entry. The mapping has a further effect for sessions that go through an LLM gateway: they assume the mapped Claude model's context window, the size that a session compacts a long conversation to stay within. The field that creates this mapping is `behavesAs`, which needs Claude Desktop 4.29.0 or later.